The Spark plugin in the Claude marketplace can give Claude access to any email account set up in Spark. Its listing names six account types as included: Gmail, Outlook, Exchange, iCloud, Yahoo and IMAP. The feature appears under the heading "Connect any account." Spark connects Claude to the Spark app on macOS or Windows so that Claude can work with the user's emails.